Crossing a configured context threshold can set off an automatic cleanup on the Claude API. The earliest tool results in the conversation are removed first, proceeding chronologically, and in each one's place the API leaves placeholder text so that Claude can tell something was taken out. This behavior is tool result clearing, switched on with the `clear_tool_uses_20250919` strategy of the context editing beta.